After installing a web-data plugin in Claude Code, a product manager finds that she sometimes knows exactly which operation she wants. She would like to call it by name instead of describing it in a sentence.

The Tavily plugin allows this. Its skills can be used directly through five commands:

```
/tavily-search
/tavily-extract
/tavily-crawl
/tavily-map
/tavily-research
```

Each one corresponds to a capability in Tavily's marketplace listing. Search queries the web, extract pulls clean content from URLs, crawl saves entire websites as local markdown files, map discovers all URLs on a site, and research synthesizes multiple sources into cited reports. The commands are an alternative to natural-language prompts, which the listing also supports, so she can use whichever suits the moment.